Last spring a public library trialed a book-blurb generator under a pilot account. Now on a paid account, its director tries to approve billing again and is turned away as already connected.

The app uses linked billing in Claude Platform OAuth (beta), and the error is `user_profile_already_linked` with a description starting `This organization already has an active connection`. The library's Claude organization is connected through a different user profile of the same app, and only one connection is allowed at a time.

The developer opens platform.claude.com/customers/user-profiles and looks for another library profile showing **Linked**. Anthropic doesn't show which organization a profile is linked to, so the director confirms that the linked organization is the library's. Two options follow: bill the library through the pilot profile, or unlink it and send the director to approve again with the profile that was refused.